**I followed the advice to revoke the setup token right after our MCP tunnel came up. A TLS-intercepting forward proxy is arriving next quarter. That means `tunnel-gateway` can stay stock, correct?**

Not if the setup component created your running install's certificate authority (CA). In that case a Claude Enterprise MCP tunnel still counts as a setup-token install when you pick images to rebuild, revoked token or not. The reason is that a later setup run can fail without the forward proxy's CA.

So build `tunnel-gateway`, which runs the setup component, with the forward proxy's CA if you exempt the tunnel client from inspection. If the forward proxy will inspect all connections, build both `tunnel-gateway` and `tunnel-client`.